`JoinParam4WithoutLogin` is a struct in the Zoom Meeting SDK for Linux. As shown in the Linux reference of the partner-built Zoom plugin (`anthropics/knowledge-work-plugins`), it carries the meeting number, several string fields and two flags for starting with video or audio off. The excerpt below leaves out its `userZAK`, `app_privilege_token` and `onBehalfToken` fields:

```cpp
UINT64 meetingNumber;               // Meeting number
const zchar_t* userName;            // Display name
const zchar_t* psw;                 // Meeting password
const zchar_t* vanityID;            // Personal link name
const zchar_t* customer_key;        // Customer key
const zchar_t* webinarToken;        // Webinar token
bool isVideoOff;                    // Start with video off
bool isAudioOff;                    // Start with audio off
```